`client.beta.sessions.events.list` supplies the history in the Python reconnect pattern for Claude Managed Agents (beta). It is called inside the open stream, which buffers in the meantime. The loop passes over `event_start` and `event_delta` types (delta previews, not enabled on this connection) before any ID check, drops IDs found in `seen_event_ids`, and records new ones.

```python
with client.beta.sessions.events.stream(session.id) as stream:
    history = client.beta.sessions.events.list(session.id)
    seen_event_ids = {past_event.id for past_event in history}

    for event in stream:
        if event.type == "event_start" or event.type == "event_delta":
            continue
        if event.id in seen_event_ids:
            continue
        seen_event_ids.add(event.id)
        if event.type == "session.status_idle":
            break
```